**Duplicates are cheap to remove, a skipped session never returns**

Overlapping polling windows make some sessions show up twice, which is fixed by deduplicating sessions on `id`, fetching their transcripts again, and deduplicating messages on `id`. Windows that merely touch cause a worse problem with Compliance API local sessions (Claude Enterprise, on users' machines). If a session's last call was still being indexed during one run, the next bound passes it, no later run lists it, and no error appears. For that reason each run reaches back a few minutes before the prior run's start time when setting `updated_at.gte`.